A wind-farm operator's software team lists three hard jobs for Claude: debugging a tricky control-loop function, an hour-long agent run that rewrites a data pipeline, and the most exhaustive analysis possible of a turbine failure. They want to know how high to turn Claude up for each.

The upper levels of the effort parameter (`output_config.effort` in the Messages API) map onto these as a general guide:

- `high` lets Claude spend as many tokens as the task needs for excellent results. It suits complex reasoning, difficult coding problems and agentic tasks, so it fits the debugging.
- `xhigh` extends capability for long-running agentic and coding work, over 30 minutes with token budgets in the millions, like the pipeline rewrite.
- `max` has no token constraint except the output token limit and targets the deepest reasoning and most thorough analysis.

Not all models offer `xhigh` and `max`, and model-specific recommendations take priority.